Onboarding notes at a podcast network say that Claude can use "the production toolkit" in Slack, but the new platform engineer can't tell what that is or which teams have it. She starts asking channel owners one by one.

What the notes describe matches a Claude Tag Bundle: a named set of access, such as connectors and repositories. The Claude Tag API, a beta for Claude Enterprise organizations only, shows the channels and workspaces to which each Bundle is attached, so she can stop polling colleagues. She calls List Bundles to find the Bundle's `capp_` ID and then lists its targets, which are its attachments.

Targets cover only channels and workspaces. A Bundle attached to anything else, such as the Slack defaults or a rule that covers many channels, has to be checked in claude.ai.